**`https://claude.ai/admin-settings/tunnels`**

`https://claude.ai/admin-settings/tunnels` is the address of **Organization settings > Tunnels** in claude.ai, where an Owner of a Claude Enterprise organization creates an MCP tunnel by clicking **Create tunnel**. The name entered there can't be edited afterward. Two values then go to the engineer who deploys the stack: the **Tunnel ID**, which has the prefix `tnl_`, and the **Domain**, which resembles `abc123.tunnel.anthropic.com`.